For months, a subtitle-editing service has started one container per agent session with `ant beta:worker run` as the entrypoint. Now the agent should also remember each studio's style preferences from job to job, so the team attaches a memory store to new sessions.

That change forces a different entrypoint. In a self-hosted environment for Claude Managed Agents (beta), the worker inside the container is what makes stores available, and the `ant` CLI worker does not mount them. A session with stores attached needs the SDK worker, in Python `EnvironmentWorker(...).handle_item()`; TypeScript has `handleItem()` and Go has `HandleItem()`. It services one already-claimed work item and falls back to `ANTHROPIC_WORK_ID`, `ANTHROPIC_ENVIRONMENT_ID`, `ANTHROPIC_SESSION_ID` and `ANTHROPIC_WORK_SECRET`.

Sessions without stores can keep `ant beta:worker run`. Self-hosted memory stores are unavailable on Claude Platform on AWS and Claude Models on Google Cloud (Anthropic managed).